**Q: Our finance team wants Claude spend broken down per project instead of one big number. Can I do that from the TypeScript SDK?**

Yes, starting with version 1.20.0 of the Anthropic TypeScript SDK, released on 2026-12-10. That release added two ways to slice the usage and cost reports: filtering and grouping by claude.ai Project, and filtering and grouping by Project tag. It also added support for Project tags in the Admin API. If several projects belong to one budget line, grouping by Project tag is the closer fit, and grouping by claude.ai Project gives a per-project view.

The same 1.20.0 release made one unrelated addition: `delivery_health.traces` on beta telemetry destinations.